**Memo to a new teammate: why our worker also runs tools**

Welcome aboard. You will notice that our agents call internal services through the sandbox worker, and this memo explains the arrangement.

We use Claude Managed Agents with a self-hosted sandbox. Custom tools in self-hosted sandboxes are in beta on the Claude API and on Claude Platform on AWS, under the beta header `managed-agents-2026-04-01`.

A custom tool is one that our code executes. When the agent wants it, the agent emits an `agent.custom_tool_use` event and then waits. Our code does the work and replies with a `user.custom_tool_result` that matches the call. The worker, the process running inside our sandbox, is allowed to be that code.

You will meet custom tools in two roles. Some are functions we wrote ourselves. Others are the tools of an MCP server that lives inside our network, wrapped as custom tools so that we have no tunnel to run.

Putting the tools in the worker gives us two limits you should know before adding one:

- **Reach.** The tool gets the internal services, credentials and network egress configured for the sandbox, and nothing beyond them. If your new tool cannot contact a service, look at the sandbox configuration.
- **Keys.** The environment key is what authorizes posting custom tool results, so the Claude API key does not go on the worker host.

You may be tempted to try the `ant` CLI worker for a quick experiment. It has no mechanism for registering a custom tool implementation, so among the prebuilt workers only the SDK worker can serve these tools. Where we use the sandbox-per-session pattern, the SDK worker runs inside the sandbox.